Enterprise Frontier Safeguards (EFS) access on Claude Platform normally starts with an acceptance of terms. The person who accepts for the organization needs the Organization Admin role in the Claude Console. There is one shortcut: an organization that already received access from its Anthropic account team skips this step. There is also one gate, since EFS, which is in beta, is limited to eligible organizations. An organization that Anthropic hasn't approved must apply for EFS before anything else.